A developer inherits a recipe-planning service whose Claude API calls are scattered across the repository. Spend is climbing, and past fixes were one-off tweaks with no record of what they saved. The developer wants a single review of everything that drives the bill.

The workflow for that is:

```
/claude-api cost-optimize
```

It is the holistic cost pass, covering request shape, caching, loop structure, output, batching, effort and model. It begins by establishing three things: the scope, the quality bar and the baseline. It works in cost per completed task, and it applies free wins such as prompt caching before tradeoffs such as model choice. It ends with two deliverables: the cost profile and the changes. The developer of the recipe service therefore gets both an account of the spend and the changes that address it.